**Should prompt caching be avoided under zero data retention?**

*An old internal note of ours says caching means persistence, so leave it off under ZDR. Still valid?*

The note is mistaken. Prompt caching on the Claude Messages API (`/v1/messages`) has an unqualified "Yes" for zero data retention (Legacy ZDR and the beta Enterprise Frontier Safeguards ZDR) and for HIPAA readiness. Your prompts and Claude's outputs are not stored. KV cache representations and cryptographic hashes are held in memory for the cache's time to live (TTL), then promptly deleted after expiry.

The related cache diagnostics feature (`diagnostics`) is rated separately: qualified for ZDR, not HIPAA eligible. Under Legacy ZDR, "Yes" extends to a Covered Model (30-day retention otherwise) only if your organization qualifies to use it that way.